Two access checks come ahead of the first call to Claude Models on Google Cloud (Google managed). One concerns the project: it has to be a Google Cloud project that can use Agent Platform. The other concerns the identity that sends the requests, which must hold an IAM role allowing it to call the models. The permission to look for in that role is `aiplatform.endpoints.predict`, and Agent Platform User (`roles/aiplatform.user`) is a role known to carry it.